**Labeling a directory as an MCP resource**

Directories and other non-regular files can lack a standard MIME type, which leaves an MCP server without an obvious value when it describes them among its filesystem-like `file://` resources. A resource is data that the server exposes to clients under a unique URI. Version 2026-07-28 of the Model Context Protocol offers an optional solution: the server is permitted, though not required, to use an XDG MIME type for these entries. For a directory, that type is `inode/directory`.